Operators who host Claude Managed Agents themselves can have Claude look over agent sessions every day and report risky behavior. The same review can raise an alert when behavior is high risk, and it can pause a risky agent without anyone stepping in. The feature that does this is called risk detection. It has to be turned on, and not every self-hosted server is able to run it.